**Q: Our researchers use the Claude Science plugin a lot, but the `science` line in the Claude Enterprise per-user cost report is small. Where's the rest?**

It may be under the chat and Cowork products. With `group_by[]=product` on the legacy `GET /v1/organizations/analytics/user_cost_report` endpoint, the value `science` is Claude Science. Use of the Claude Science plugin in chat and Cowork, however, can be reported under `chat`, `cowork` or `chat_cowork_unified` (Chat and Cowork unified, meaning Cowork's features inside claude.ai chat) instead. The `science` rows alone can therefore leave out plugin use, so check those three values for the same users.

The endpoint is available on a Claude Enterprise plan and requires an API key with the `read:analytics` scope.